**What's the full sequence of messages when Claude writes some text and then calls a tool, with Agent SDK streaming on?**

With partial messages enabled in the Claude Agent SDK, the order is:

```text
StreamEvent (message_start)
StreamEvent (content_block_start) - text block
StreamEvent (content_block_delta) - text chunks...
AssistantMessage - complete text block
StreamEvent (content_block_stop)
StreamEvent (content_block_start) - tool_use block
StreamEvent (content_block_delta) - tool input chunks...
AssistantMessage - complete tool_use block
StreamEvent (content_block_stop)
StreamEvent (message_delta)
StreamEvent (message_stop)
... tool executes ...
... more streaming events for next turn ...
ResultMessage - final result
```

Each block opens, streams its deltas, yields a complete `AssistantMessage`, and then closes. After both blocks, `message_delta` and `message_stop` end the message. The tool runs next, the following turn streams its own events, and a `ResultMessage` delivers the final result. In TypeScript, the `StreamEvent` lines are messages with `type: 'stream_event'`.